Control over when the Claude app on an iOS device updates can rest with an IT team instead of the person using it. That is the case for employees whose organization installed the app through Intune in its managed form for Enterprise plans, called Claude for Intune. An employee with that installation who notices a missing feature depends on IT for the timing of the update.